**Any concrete time savings from named Apollo customers?**

Two appear in Anthropic's customer story about Apollo, the sales engagement platform that uses Claude for its AI messaging. Dan Vovan at FLO EV Charging said that "Apollo's email creation tool cut my writing time by 80%." Conner Eagleton at Qualytics reported on a different task: "Apollo's AI prospecting tools cut my prospecting time by almost 40%." The 80% figure concerns time spent writing emails, while the figure of almost 40% concerns time spent prospecting. Both quotations are the customers' own reports of their experience.